**Steps to change the data-for-training option in Claude from a browser?**

For a consumer account such as Claude Free, Pro or Max, the option is called "Help Improve Claude", and it determines whether Anthropic may use your data to improve Claude. On desktop or in a browser:

1. Select your name from the settings menu and click the drop-down button.
2. Select Settings.
3. Select Privacy.
4. Under "Help Improve Claude", click the button to toggle it off or on.

Turning it off doesn't remove data from training already started or from models already trained, and conversations flagged by Anthropic's safety classifiers may still be used for trust and safety purposes.